Wanting to be helpful, the maker of a fantasy-football stats agent on `claude-fable-5` returns a screenshot and a note saying "done" whenever Claude moves between tabs.

Both extras have to go. In the browser use tool (`browser_toolset_20260801`), the tab management members `new_tab`, `switch_tab`, `close_tab`, and `list_tabs` share one success format: `content` is exactly one `browser_state` block describing the open tabs, with no text and no image. The API writes the text Claude receives.

```json
{
  "type": "tool_result",
  "tool_use_id": "toolu_01WvHSbQVV9j5nWGvTmk4vNL",
  "toolset_name": "browser",
  "content": [
    {
      "type": "browser_state",
      "tabs": [
        { "tab_id": "tab-1", "title": "Roster", "url": "https://example.com/roster" },
        { "tab_id": "tab-2", "title": "Scores", "url": "https://example.com/scores", "active": true }
      ]
    }
  ]
}
```

That result could answer a switch to `tab-2`. A failure flips the format: `content` holds ordinary error text, `is_error: true` is set, and the `browser_state` block is absent.